**Moving a file across the paths an approval policy covers**

Relocating a file in a single GitHub pull request, so that it enters or leaves the paths covered by a Claude Approvals policy's rules, can stop the approval check from running. Claude then comments that Approvals "did not run on this change". Split the work so that the addition under the new name and the removal of the old file happen in separate pull requests. A file move is only one cause of this comment, so follow whatever instruction the comment itself gives.